**Worked example: what a budget limits on a daily Claude Managed Agents job**

Suppose a founder runs an agent once a day through a scheduled deployment, the Claude Managed Agents feature that starts a session on each cron firing. The founder gives the deployment a `budget` whose amount is "500". Budget amounts are in cents, so this is $5.

*What the $5 covers.* A deployment applies its `budget` to every run separately. Monday's session is capped at $5 of list cost, and Tuesday's session gets its own $5 cap. A session `budget` is a hard cap, but only on that single session.

*What it leaves uncovered.* Thirty daily runs could each spend up to the cap, for as much as $150 in list cost, without the deployment's budget stopping the series. Claude Managed Agents has no cumulative cap per agent or per deployment. The broader control is in the Console, where organization and workspace spend limits continue to apply on top of session budgets.

*How the founder finds out.* A webhook event named `session.budget_reached` exists. When writing a webhook handler, the founder should not copy names from the event stream, because some differ. `session.status_idled` is an example of a webhook name that differs from the stream's naming.

*Which other rails are available.* The per-session `budget` and the workspace spend limit are two of the native safety rails. The others are the `max_iterations` bound on an outcome (default 3, maximum 20), `read_only` memory, a `limited` networking allowlist and `always_ask` permission policies. The design notes for the launch-your-agent skill, in cma-primitives.md of the anthropics/launch-your-agent repository, recommend using these in place of hand-rolled guardrails.